The Claude API's Get Workspace Member endpoint has two path parameters, and both are strings. The first, `workspace_id`, is the ID of the Workspace. The second, `user_id`, is the ID of the User whose membership you want to retrieve. Both values go directly into the URL:

```
GET /v1/organizations/workspaces/{workspace_id}/members/{user_id}
```